`MessageCreateParams.CacheControl` is the top-level form of the prompt caching property in the Claude C# SDK, set on the request itself. Two other types expose a property of the same name. A tool definition has `Tool.CacheControl`, and a text block, such as the `TextBlockParam` that holds a system prompt, has its own `CacheControl`.